# Review of a Claude Tag admin runbook (Team plan)

A new admin drafted five runbook lines for Claude Tag, which runs `@Claude` in paired Slack workspaces. The organization has the Team plan's single **Respond in channels** switch. Each line needs a correction.

**Draft: "To exclude #random, use Respond in channels for that channel."**
The switch has no per-channel setting. Add a blocked channel pattern for the channel.

**Draft: "If a notice says Claude Tag is turned off for this workspace or channel, turn on Respond in channels."**
The notice "These settings aren't applied while Claude Tag is turned off for this workspace or channel; the org-wide Enable Claude Tag setting doesn't override that" means the workspace, or the channel's workspace, was turned off on its own. The switch can't override that, and the admin page has no control for that workspace setting while you have the single switch.

**Draft: "If setup is reported incomplete, disconnect and start again."**
Disconnecting permanently deletes the workspace's Claude data. Select **Resume** *workspace* **setup** beside the notice and finish setup. On a channel's page, the label names the channel's workspace.

**Draft: "To wipe a workspace's data, disconnect and re-pair at once."**
Wait a few minutes before pairing to the same organization, since a pairing that arrives while deletion is starting can cancel it. The Slack app is still installed, so a workspace admin sends `@Claude connect` to pair with the same or another organization. Once deletion has run, the new pairing starts without that data.

**Draft: "Uninstall the Slack app instead of disconnecting to preserve the data."**
Uninstalling from the workspace deletes the same data as disconnecting, whether or not a disconnect came first. Slack Enterprise Grid has an exception.